**Is there any way to find the ID of a classic claude.ai project that was already deleted?**

Use List projects in the Compliance API. Among the three bulk sources of project IDs (the spend CSV export, the Claude Enterprise Analytics API, and the Compliance API), it is the one that lists every project, including deleted classic projects and projects nobody has used. The ID is in the `id` field.

You need the Compliance API turned on and a key with the `read:compliance_user_data` scope. That scope is broad: a key that has it can read every chat, file, and project in your organization. Keep it on a separate key, not on the key that sets project tags (a beta feature, header `ce-project-tags-2026-10-09`).